Message threads are not available on Claude Models on Google Cloud (Google managed). Enabling Resumable Messages, the beta feature (header `resumption-2026-10-08`) that continues a stopped turn with a resumption token, doesn't alter this, and neither does leaving it off. The platform supports Resumable Messages in beta, but that support doesn't bring message threads with it.